**One short model name, different models on three clouds**

A consultant named Hana uses Claude Code for three clients: one on Google Cloud's Agent Platform, one on Microsoft Foundry and one on Amazon Bedrock. She picks `sonnet` everywhere and, after an update, notices that the sessions no longer show the same model.

`sonnet` and `opus` are model aliases, short names that Claude Code maps to a specific model version, and the mapping depends on the platform. Claude Code 2.1.332 (November 25, 2026) changed the `sonnet` alias on Agent Platform and on Foundry to Sonnet 5.5. It also changed Foundry's `opus` alias to Opus 5.5. On Amazon Bedrock, `sonnet` stayed at Sonnet 4.5.

As of that release, Hana's `sonnet` choice means Sonnet 5.5 for the Google and Microsoft clients and Sonnet 4.5 for the Bedrock client.